What a Claude API cost change really saved becomes known only after it is applied and measured in a validation run. Any figure written down before that point, whether it came from a usage report, application logs or Anthropic's published runs, is a forecast used to choose where to spend effort. A cost report should keep the two visibly apart: measured outcomes are the results, and the earlier expected savings and ceilings remain planning numbers.